Priya manages laptops for an engineering firm where all coding work should happen on shared build servers. Developers keep starting Claude Code in Claude Desktop directly on their laptops, and her reminder emails haven't stopped it.

Claude Desktop calls these local sessions, because they run Claude Code on the user's own computer. An administrator turns them off with the `disableDesktopLocalSessions` key in Claude Code's managed settings, deployed to each user's computer:

```json
{
  "disableDesktopLocalSessions": true
}
```

The value must be the JSON Boolean `true`. The key needs Claude Desktop v1.37937.0 or later. Once it applies, Desktop also refuses an SSH connection that points back to the user's own computer. These steps are for users who sign in to Desktop with a Claude account.